# Comparing resource lifecycles through IAM verbs on Claude Platform on AWS

Five resource families on Claude Platform on AWS share a common core of AWS IAM actions (prefix `aws-external-anthropic`) but differ in how a resource is changed or retired.

| Base route | `POST` base | `GET` base | Read one | Other writes |
| --- | --- | --- | --- | --- |
| `/v1/messages/batches` | `CreateBatchInference` | `ListBatchInferences` | `GetBatchInference` | `CancelBatchInference`, `DeleteBatchInference` |
| `/v1/files` | `CreateFile` | `ListFiles` | `GetFile` | `DeleteFile` |
| `/v1/skills` | `CreateSkill` | `ListSkills` | `GetSkill` | `UpdateSkill`, `DeleteSkill` |
| `/v1/agents` | `CreateAgent` | `ListAgents` | `GetAgent` | `UpdateAgent`, `ArchiveAgent` |
| `/v1/sessions` | `CreateSession` | `ListSessions` | `GetSession` | `UpdateSession`, `ArchiveSession`, `DeleteSession` |

**Deleting.** Each `Delete` action authorizes `DELETE` on the resource's ID: `/v1/messages/batches/{id}`, `/v1/files/{id}`, `/v1/skills/{id}` and `/v1/sessions/{id}`.

**Archiving and cancelling.** These are `POST` requests to a sub-route. `ArchiveAgent` covers `/v1/agents/{id}/archive`, `ArchiveSession` covers `/v1/sessions/{id}/archive`, and `CancelBatchInference` covers `/v1/messages/batches/{id}/cancel`. Among the five families, sessions alone offer both archive and delete.

**Updating.** `UpdateAgent` authorizes the single route `POST /v1/agents/{id}`. Files and batches have no `Update` action.

**Reading.** A `Get` action often reaches past the resource's own ID route. `GetAgent` covers `GET /v1/agents/{id}` and `GET /v1/agents/{id}/versions`. `GetFile` adds `GET /v1/files/{id}/content` to `GET /v1/files/{id}`. `GetSkill` extends from `GET /v1/skills/{id}` to `/versions`, `/versions/{version}` and `/versions/{version}/content`. A principal limited to read-only access can therefore download the bytes of files and of skills, in addition to listing them.